# Why the sequence matters when an EFS bucket changes

Under Enterprise Frontier Safeguards (EFS, in beta), Anthropic can write a workspace's Sealed Safety Data to a customer-owned Amazon S3 bucket, using IAM roles in the customer's AWS account. Each ordering rule for replacing or retiring such a bucket guards against one specific failure.

*Swap, and never clear first.* In the Claude Console, a workspace moves by having the new bucket selected under **Sealed Safety Data storage**, followed by a save. When the old bucket is also chosen under **Safety Case and Transcript storage**, the new one is selected there too before saving. Taking the old bucket off as a preliminary step is a mistake, because new Sealed Safety Data can then go to Anthropic-managed storage.

*Build beside the old setup.* The new bucket gets its own CloudFormation stack, or its own folder under Terraform. Updating the existing stack so that it points at a different bucket cuts Anthropic off from the old bucket while that bucket still holds your data.

*Expect overlap.* The save doesn't take effect at once. For a while, new Sealed Safety Data can keep landing in the old bucket, and seeing objects in the new bucket doesn't mean that this has stopped. Removing the old bucket or Anthropic's access to it early can lose new data, so both stay.

*Revoke last.* To stop using a bucket altogether, take it off each workspace, keep it while it drains (the period when it shows as **Draining**), and remove Anthropic's access as the final action. This path also changes the workspace itself: one that no longer sends Sealed Safety Data to your bucket leaves EFS.